**Q: Some of our Claude Code users in auto mode get "Request too large" through our gateway, even though their prompts don't seem big. Could auto mode be involved?**

Yes, it could. For auto mode's server-side checks, Claude Code sends a `safeguards` field in the request, and requests that carry it can be up to about 1 MB larger. If developers behind your gateway report `Request too large` or any other size error, review the request size limits you've configured and see whether they leave room for that. Stripping the field isn't the fix, because `safeguards` is one of the things the gateway has to pass through for the checks to work.